An IT administrator, Olu, gets a ticket from an engineer who added `WebFetch(domain:example.com)` to a personal Claude Code settings file and saw no change. The rule is spelled correctly, so the cause lies elsewhere.

WebFetch is the tool Claude Code uses to look something up on a web page, and permission rules decide which domains it may fetch. Olu's organization sets `allowManagedPermissionRulesOnly`. With that setting in place, Claude Code ignores a rule in a user's own settings file for `WebFetch` calls. The engineer can't fix this alone, and an administrator has to add the rule to managed settings.

Managed settings are also the place for any `WebFetch` rule meant to apply to a whole organization. Until now Olu had been emailing the rule around for people to paste into their own files. Putting it in managed settings applies it across the organization.